**Preventing siloed thinking in a life sciences AI team**

Siloed thinking is prevented, in Anthropic's recommendation, by giving a specialized AI team representation from across functions. The same team should also be set up so that accountability is clear. These two structural points apply to centers of excellence, the teams that sustain and expand AI capability, as described in Anthropic's Enterprise AI Transformation Guide for Life Sciences.